Is the branch recorded as `main` or as something longer? A developer on a hiking-trail map keeps guessing at such values while describing which GitHub Actions runs may call the Claude API.

In Workload Identity Federation (WIF), an Anthropic federation rule matches against the claims, or named fields, inside GitHub's identity token. Decoded, a token for a push to main looks like this:

```json
{
  "iss": "https://token.actions.githubusercontent.com",
  "sub": "repo:your-org/your-repo:ref:refs/heads/main",
  "aud": "https://api.anthropic.com",
  "repository": "your-org/your-repo",
  "repository_owner": "your-org",
  "ref": "refs/heads/main",
  "sha": "abc123...",
  "workflow": "CI",
  "actor": "octocat",
  "event_name": "push"
}
```

The branch appears in full as `refs/heads/main`, both in `ref` and at the end of `sub`. Also note that `repository` holds owner and name together, while `repository_owner` holds only the owner. With these formats in view, the trail-map developer can write match values in the same shape the token uses.